Finding the delay is half of a latency fix, and trying a remedy is the other half. For software that calls the Claude API, one command covers both halves: it measures the places where the application is held up waiting on the API, and it tests changes that cut the waiting while keeping output quality from falling. That command belongs to the Claude API skill and is entered in Claude Code as follows:

```
/claude-api latency-optimize
```